**Where do the ampersands go in `BetaClearToolUses20250919EditParam`? I keep guessing which values are pointers.**

Inside that struct, only one spot takes `&`: the `OfInputTokens` variant of `Trigger`. In the Anthropic Go SDK, this edit clears old tool results under the Claude API's `context-management-2025-06-27` beta, and its fields differ in shape. `Trigger` is a union whose `OfInputTokens` variant holds a pointer to `BetaInputTokensTriggerParam`. `Keep` (`BetaToolUsesKeepParam`) and `ClearAtLeast` (`BetaInputTokensClearAtLeastParam`) are plain structs, assigned directly with no pointer and no union wrapper:

```go
Trigger: anthropic.BetaClearToolUses20250919EditTriggerUnionParam{
    OfInputTokens: &anthropic.BetaInputTokensTriggerParam{Value: 30000},
},
Keep:         anthropic.BetaToolUsesKeepParam{Value: 3},
ClearAtLeast: anthropic.BetaInputTokensClearAtLeastParam{Value: 5000},
```

All three inner structs carry their number in a field named `Value`. The figures shown are examples.